**What principles sit behind Anthropic's approach when a government asks for user data?**

Anthropic grounds its policy on governmental requests for user information in trust and transparency, which it calls paramount values. Three commitments follow from them. Information about customers or end users is disclosed only under valid legal process, with an exception for emergencies that Anthropic believes may result in imminent physical harm or death and that prompt disclosure may avert. Each request is evaluated for legal validity, and overly broad or vague ones may be rejected. Users also get notice when their data is requested, unless Anthropic believes the law prohibits it or another rare exception applies.